**Could someone show a full TypeScript definition of a code-review agent in Claude Managed Agents, one that can also trigger my tests?**

One `client.beta.agents.create` call covers the name, model, system prompt and tools. The `tools` array holds the built-in toolset next to your own `custom` tool:

```typescript
const agent = await client.beta.agents.create({
  name: "Code Reviewer",
  model: "claude-opus-5-6",
  system: "You are a senior code reviewer.",
  tools: [
    {
      type: "agent_toolset_20260401",
      default_config: { enabled: true, permission_policy: { type: "auto" } },
      configs: [
        { name: "web_fetch", enabled: false },
        { name: "web_search", enabled: false },
      ],
    },
    {
      type: "custom",
      name: "run_tests",
      description: "Run the test suite",
      input_schema: {
        type: "object",
        properties: {
          test_path: { type: "string", description: "Path to test file" },
        },
        required: ["test_path"],
      },
      permission_policy: { type: "auto" },
    },
  ],
});
```

Create the agent once during setup and reuse its ID for sessions. Under the `auto` policy, a call can pause for your approval; answer `deny` when nobody is watching the run.